**Checking whether an edit helped**

To learn whether a change to a Claude prompt made it perform better, a developer first needs a baseline score for the original version. With that score in hand, they edit the prompt and rerun the whole process, including sending the sample inputs through Claude, grading the responses and averaging the scores. This cycle of modifying and rerunning is step 5 of the prompt evaluation workflow, called "change prompt and repeat".